Gareth's travel booking assistant currently runs each customer message through all three of his Claude API prompts (bookings, refunds and destination advice), and then his code tries to pick the best reply. Because every prompt sees every kind of message, he has padded each one with instructions for cases it was never meant to handle.

A routing workflow is arranged differently. A router makes an initial Claude call to categorize the request, and the user input then goes to only one specialized pipeline, not all of them.

That restriction allows each pipeline to be highly optimized for its specific use case, with its own workflow, prompts or tools. Gareth can give the refunds pipeline its own set of tools and steps, keep destination advice as a single focused prompt, and remove the padding from all three.